**Permanent archiving and API keys in Anthropic Terraform teardown**

Keys can be archived for good as a side effect of a teardown with the Anthropic Terraform provider. Developer API keys go with their workspace when `anthropic_workspace` is destroyed, and service account keys go with their account when `anthropic_service_account` is destroyed. Archiving is just as permanent for `anthropic_federation_issuer` and `anthropic_federation_rule`. An OpenTelemetry destination is deleted and not archived, which is the behavior of `anthropic_telemetry_destination`. Active deletion protection on a resource blocks `terraform destroy` with an error.